**Created a routine with a normal top-level message, not in a thread. All I see is a short note from Claude each time it runs. Where's the actual work?**

Open the thread under that note. When a Claude Tag routine, meaning a scheduled job, is set up at a channel's top level, Claude usually announces each run in a short top-level message and then does the work in the thread beneath it. The brief message you're seeing is the announcement.

Routines created from inside a thread behave differently: they usually report back in that same thread each time they run. If you'd prefer that, set the routine up from the thread and ask Claude to report there.